# Incident review (illustrative): a ticket summarizer stopped finding its summary on Claude Fable 5.2

**Setup.** A Python service used the Messages API to summarize support tickets and look up orders with a tool. It ran on Claude Opus 4.8 and never sent a `thinking` field. The team changed only the model ID, to `claude-fable-5-2`.

**Symptoms.** Reading the summary failed on some responses, and output token counts rose.

**Cause.** Leaving out `thinking` means different things on the two models. Claude Opus 4.8 doesn't think unless asked. Claude Fable 5.2 runs adaptive thinking, in which the model decides when and how much to reason, and `thinking` blocks can come before the `text` blocks. The service assumed the first block held the answer.

```python
# Before
summary = response.content[0].text

# After
summary = "".join(b.text for b in response.content if b.type == "text")
```

The higher counts had the same origin: Claude Fable 5.2 bills thinking tokens as output tokens, and `max_tokens` has to hold the thinking and the reply together.

**Actions.**

1. Content blocks are now chosen by `type`, never by position.
2. The team revisited `max_tokens` and ran a new sweep of `effort` levels on its own evals. `effort` sets how deeply the model thinks, and a lower level produces less thinking. No value tuned for Claude Opus 4.8 was carried over.
3. The order-lookup loop returns every `thinking` block unmodified with the tool results, empty blocks included.
4. For the debug console, `thinking.display` is set to `"summarized"` so engineers see readable summaries. The console only shows that text, and no program logic parses it.

Turning thinking off was not an option, since `thinking: {type: "disabled"}` returns a 400 error on Claude Fable 5.2.